**Q: Exported a variable in my terminal, but my eval scaffold script sees it as empty. Bug?**

That's intended. A scaffold script, the Bash script named in `context.scaffold_script` that prepares a case for `claude plugin eval` in Claude Code, doesn't inherit your full shell environment. It starts in the run's empty workspace with a small fixed set of variables:

- `PATH`, taken from your shell
- `HOME`, pointing at the run's temporary home directory
- `TMPDIR`
- a few constants, such as `TERM=dumb`

Everything else you exported stays out. The case's `EVAL_*` variables don't reach the script either, so it can't rely on those. Because `HOME` is the temporary directory, a `~` path in the script resolves there and not to your real home directory.